Undefined-field errors greet a developer who upgrades a Go podcast show-notes generator to v2 of the Claude SDK, for API version `2026-10-21`. The lines that fail touch two settings on beta messages, plus a type and constants used with one of them.

`BetaMessageParam` is now a union of per-role structs, and `ClearAt` and `OutputConfig` moved from it to `BetaSystemMessageParam`, the struct held in the union's `OfSystem` field. Code reaches them through that field:

```go
// v1
clearAt := message.ClearAt

// v2
if message.OfSystem != nil {
	clearAt := message.OfSystem.ClearAt
	_ = clearAt
}
```

The related names followed the move. The `BetaMessageParamClearAt` type and its constants now have names that start with `BetaSystemMessageParamClearAt`, so replacing that prefix across the project fixes those references.